# Troubleshooting held tool calls in the Anthropic Python SDK tool runner

These entries concern `client.beta.messages.tool_runner()` with `stream=True` and `run_tools_eagerly=True`. A held call is one that waits, without running, until the loop body ends. A thread is the message thread in which the runner keeps its conversation by default.

**A call that was held when I left the loop ran later.** Exiting the loop early does not end the runner. `runner.until_done()` resumes it, runs the held call and returns the final message. A runner that is given the beta `resumption` token runs the call too. Only a new runner on the same thread gives the held call an error result instead. When the runner will not be resumed, stop it with `runner.close()`, or `await runner.close()` for the async runner, which also ends its OpenTelemetry span.

**`until_done()` did not run the held call.** Check how the reply stopped. After `max_tokens` or `server_timeout`, `until_done()` only stops holding the call, and the next runner on the thread is the one that runs it.

**Nothing ran during streaming after a resumed turn.** When a `resumption` token continues a turn that has calls waiting, those calls are held, and no call of that reply runs until the loop body ends.

**A call ran a second time after resumption.** The waiting calls run once the loop body ends, even if an earlier runner already ran them.

**`resumption` was turned off during the run.** With `resumption` enabled (beta), the runner sends the token of a `pause_turn`. If there is no token, it disables `resumption`.

**Some requested calls were skipped.** Under the `resumption-2026-10-08` beta, the runner does not run the calls that come before a `fallback` block.